Mantic, which is listed in the Claude marketplace under the tagline "Explore judgemental forecasts", has four scenario tools for Claude:

```
propose_scenarios
add_scenarios
get_forecast_scenarios
get_scenario_cdfs
```

They account for four of the 24 tools named in Mantic's listing. The rest of the list deals with forecasts, drafts of forecasting questions, dashboards and search.